To trim the cloud bill, a developer at a photo-printing shop drafts changes for one Google Cloud Storage bucket: expire objects after a week, switch off versioning and enable Requester Pays. A colleague suggests adding soft delete as a safety net. The bucket was created by `customer-bucket-setup-gcs.tf` for customer-owned storage in Enterprise Frontier Safeguards (beta), and it holds Sealed Safety Data.

All four changes should be dropped, because altering what that Terraform file created can lose data or end Anthropic's access to the bucket. The off-limits changes include:

- Adding a lifecycle rule that deletes objects.
- Turning off versioning.
- Changing or removing the file's rules, roles, grants or labels.
- Turning on soft delete, a retention policy, object retention, a default hold or Requester Pays.

The bucket's own lifecycle rules already delete each object of Sealed Safety Data after it is 28 days old.